**Q: So I have a file ID, I called `GetMetadata` in the Go SDK, and I was hoping the file itself would be in there. How do I get the actual contents?**

Call `client.Files.Download`. The Anthropic Go SDK fetches metadata and content with two methods.

`client.Files.GetMetadata` sends GET /v1/files/{file_id}, takes an `anthropic.FileGetMetadataParams`, and returns `(*anthropic.FileMetadata, error)`.

`client.Files.Download` sends GET /v1/files/{file_id}/content, takes an `anthropic.FileDownloadParams`, and returns `(*http.Response, error)`. That result is a raw HTTP response, not a type from the `anthropic` package.

Both methods take the context first and the file ID as a string second.

```go
// metaQuery is an anthropic.FileGetMetadataParams
meta, err := client.Files.GetMetadata(ctx, fileID, metaQuery)

// downloadQuery is an anthropic.FileDownloadParams
resp, err := client.Files.Download(ctx, fileID, downloadQuery)
```